**Same setup as the parent, without the tool-call clutter**

You may want a helper in Claude Code that shares your conversation's message history, model, tools, and system prompt, yet keeps its intermediate work out of your conversation. With this kind of subagent, the parent never gains the helper's own tool calls and receives just the final result at the end. That combination of fully inherited input and result-only output describes a fork.